Before pointing Claude at a yarn shop's real stock system, a developer wants something trivial at the far end to test the plumbing. He has already saved the sample Python server as `hello_server.py` in `mcp-tunnel/`.

Both install paths for MCP tunnels on Claude Platform (research preview), with or without programmatic access, add that server the same way, by appending a service to the compose file:

```bash
cat >> docker-compose.yaml <<'EOF'

  hello-mcp:
    image: python:3.13-slim
    working_dir: /app
    volumes:
      - ./hello_server.py:/app/hello_server.py:ro
    command: sh -c "pip install --quiet mcp && python hello_server.py"
    restart: unless-stopped
EOF
```

The script is mounted read-only, and the container installs `mcp` before running it. One route in `config/mcp-proxy.yaml` targets the service:

```yaml
routes:
  echo: http://hello-mcp:9000
```

When the stock server is ready, he can replace the `echo` route or add his own routes beside it.